A controller at a mid-sized manufacturer has year-end control testing ahead and one staff accountant to help. She wants something that drafts the samples and paperwork, and she wonders whether she could hand the drafts straight to the auditors.

The sox-testing skill covers the drafting. It belongs to the Finance & Accounting plugin in Anthropic's GitHub repository anthropics/knowledge-work-plugins. It generates sample selections, testing workpapers, control assessments and testing templates for SOX 404 internal controls over financial reporting. She installs the plugin this way:

```bash
claude plugin marketplace add anthropics/knowledge-work-plugins
claude plugin install finance@knowledge-work-plugins
```

Handing the drafts over unchecked is ruled out. The skill assists with SOX compliance workflows but does not provide audit or legal advice. Its workpapers and assessments should be reviewed by qualified financial professionals before use in audit documentation, so her team reads and approves each one first.